# Decision guide: which Claude analysis fits a Scale-stage problem?

Anthropic's Founder's Playbook for building an AI-native startup suggests several analyses that a founder can run with Claude at the Scale stage, the phase in which the company has to become sustainable without the founder directly running daily operations.

**If you suspect that too much depends on you,** request a bottleneck map. Claude lays out every workflow, decision and approval that passes through you, then extrapolates how each fares when you are unavailable for a week. Whatever stalls is work in which your involvement can still derail progress.

**If you doubt that your existing systems will grow with the business,** pressure-test them. Map current workflows with Claude and ask what a week without you would do to each. Here a stall points to handoff criteria, escalation paths or exception handling that still need tightening. Claude can help analyze where things fail and recommend fixes, which tells you which Claude Cowork automations to update or replace.

**If you want to sign enterprise accounts,** ask for a gap analysis. Choose your three most demanding prospects or three ideal customers. Claude identifies the documentation, service level agreements (SLAs) and support infrastructure that each procurement team would expect ahead of a multi-year contract, along with your current shortfalls. Use the output to sequence technical and documentation work between Claude Code and Claude Cowork.

**If you have been collecting user interaction data,** have Claude help audit it. The playbook says Claude can find the behavioral patterns with the highest signal and design a feedback loop through which ongoing usage produces systematic model improvement.